**An unpaired Slack workspace and what Claude says there**

Claude Tag needs a Slack workspace to be paired with a Claude organization that is on a Team or Enterprise plan. The pairing flow creates that link, and it involves a Slack workspace admin sending `@Claude connect`. Until that has happened, people who mention Claude or send it a direct message don't get help with their request. They get a setup message that begins "This workspace isn't set up for Claude Tag yet."